**What `is_correct` false means in the Claude Cookbook RAG evaluation**

An `<is_correct>` value of false is the failing verdict in the end-to-end evaluation of the Claude Cookbook's Retrieval Augmented Generation (RAG) guide, published July 2, 2024. The judge, Claude 3.5 Sonnet in the recorded run, compared each Generated Answer with a reference Correct Answer. It returned false when the answer omitted a critical detail, swapped a required step for a different one, or described a different access path, such as Anthropic's direct API when the question concerned Bedrock. An answer that was only partially correct was also scored false.